A consumer-sector analyst is starting work on a clothing seller that ships online orders and also runs some shops. She wants to know which drivers the forecast should treat with special care.

The initiating-coverage skill in Anthropic's anthropics/financial-services repository answers this in Task 2 (Financial Modeling), which names e-commerce/retail as one of its common model types. The special modeling considerations it lists for such companies are:

- Revenue by product category and channel
- Store count and comp (comparable) store growth, if applicable
- Inventory turns and working capital
- Fulfillment costs
- Customer acquisition

The store item is the only one marked "if applicable". Because her company has shops, she would include store count and comp store growth; a colleague covering an online-only seller would have no stores to count. The other four considerations are listed without that condition.